A freelance illustrator watches every subscription cost. She keeps her newsletter with an email provider and wants Claude to help her read her campaign results, but she suspects that such a connection is reserved for a higher tier than the one she has.

Her provider is Brevo, and the Brevo plugin's listing in the Claude marketplace answers the question in one sentence: "Available on all Brevo plans." By that statement, her current Brevo plan is enough, and she does not need to change it to use the plugin. The statement concerns plans on the Brevo side.

Her next step is to open claude.com/marketplace/plugins/brevo and choose "Add to Claude". With Brevo connected, she can ask Claude in plain language about email campaign performance or have it draft a campaign for her review.